The worker pool in the Docker Compose stack of self-hosted Claude Managed Agents has 10 members. A worker is the part of the stack that runs a session in a sandbox container of its own, and each worker looks after a single session's container at a time. When all 10 are occupied, an additional session has nowhere to run its tools, so its tool calls wait until one of the workers frees up. This Compose stack is intended for development and is not meant for production.